**Q: I called `read_network` on a tab I'd had open for a while and got nothing back. That means the page made no requests, right?**

No. In the Claude Platform's beta Messages API, the browser toolset's `read_network` tool (input type `BetaBrowserReadNetworkInput`) reports only the requests recorded since the driver attached to the tab and since the last read. For a tab that predates the attach, an empty result does not mean there was no traffic. When there is something to report, each request comes back on its own line with five details: method, URL, status, MIME type and timing. Because the window also starts from the previous read, a second call covers the requests recorded after the first one.